**Are there kinds of data, or kinds of contracts, that rule out Enterprise Frontier Safeguards on Google Cloud's Agent Platform?**

One of each. On the data side, traffic that includes protected health information (PHI) must stay out of Enterprise Frontier Safeguards (EFS), which is in beta. A Business Associate Agreement (BAA) with your cloud provider doesn't change that: the prohibition on PHI applies with or without it.

On the contract side, what matters is a BAA with Anthropic. A company that has one can't currently get EFS for its organization on Agent Platform. So the two agreements have different effects: a cloud provider BAA doesn't lift the PHI rule, and an Anthropic BAA makes EFS unavailable on this platform for now.